# Code review: comparing a Create Agent response with its request on Amazon Bedrock

This Python check runs after a call to `POST /anthropic/v1/agents`, the beta Managed Agents endpoint on Amazon Bedrock. `body` is the request as a dict, and `agent` is the parsed JSON response.

```python
assert agent["tools"] == body["tools"]
assert agent["skills"][0]["s3_uri"] == body["skills"][0]["s3_uri"]
assert agent["multiagent"]["agents"] == body["multiagent"]["agents"]
print(agent["system"].strip())
```

**Line 1.** The returned `tools` has every default filled in, so it can hold more than the request did. For the memory toolset, a narrower comparison works: its `configs` repeats the entries that were sent, in the request's order, and is empty when none were sent. Compare the `name` values.

**Line 2.** For an `s3_mount` skill (an S3 folder of skills mounted in the sandbox), the response's `s3_uri` ends in exactly one `/`, even if the request left it off. The template variable `{session_id}` comes back as written, so no substitution is needed.

**Line 3.** `multiagent` is null for a single-threaded agent, and indexing it would raise an error. For a `coordinator`, each roster entry is resolved to `{"type": "agent", "id", "version"}`, which does not equal an ID string or `{"type": "self"}`.

**Line 4.** `system` is null until set, as is `description`.

Suggested revision:

```python
assert agent["type"] == "agent" and agent["id"].startswith("agent_")
assert agent["archived_at"] is None
sent = body["skills"][0]["s3_uri"].rstrip("/") + "/"
assert agent["skills"][0]["s3_uri"] == sent
if agent["multiagent"] is not None:
    for ref in agent["multiagent"]["agents"]:
        print(ref["id"], ref["version"])
print(agent["system"] or "(no system prompt)")
```

The `archived_at` check confirms that the agent is not archived. If the log needs a creation time, use `created_at`, which refers to version 1 on every version.